A Ruby app for a seed catalog publisher lists new agent threads under two headings, "part of a workflow" and "other." The developer sorts them by guessing from the time at which each thread appeared, and a Python reporting script copies the guess.

Claude Managed Agents (beta) states the answer in the event. `session.thread_created`, sent when a multiagent thread is created, includes `workflow_run_id`. For a workflow run's thread it holds the run's ID. For any other thread it is `null`, which each SDK language shows in its own way:

| Language | Field | No run |
| --- | --- | --- |
| Ruby | `workflow_run_id` | `nil` |
| Python | `workflow_run_id` | `None` |
| Java | `workflowRunId` | `Optional.empty()` |
| Go | `WorkflowRunID` | `""` |

PHP spells the field `workflowRunID`, and C# uses `WorkflowRunID`. The Ruby app tests for `nil` and the Python script tests for `None`.